**Beta status and platform reach of Managed Agents agent configurations**

In Claude Managed Agents, an agent is a reusable, versioned configuration that defines persona and capabilities. It bundles the model, system prompt, tools, MCP servers and skills that shape how Claude behaves during a session. A developer creates the agent once and then refers to it by ID whenever a session starts.

Agent configurations are a beta feature, and that status is uniform across models. A team that moves its agent from `claude-sonnet-5-6` to `claude-opus-5-6` stays in beta, because no model offers agent configurations outside it.

Four platforms carry the feature:

- Claude API
- Amazon Bedrock
- Claude Platform on AWS
- Claude Models on Google Cloud (Anthropic managed)

Each of the four lists the Managed Agents API with beta status and with all models. Matching status does not guarantee matching behavior, however: some aspects of defining an agent work differently on Amazon Bedrock.

Access depends on a beta header. Claude Platform uses beta headers to let developers reach experimental features and new model capabilities ahead of their arrival in the standard API. The one that agent configurations require is `managed-agents-2026-04-01`.

The Python SDK reflects the same status in its naming, since agent operations sit under `client.beta.agents`. This loop prints the version history of an existing agent, where `client` is the SDK client and `agent` is an agent created earlier:

```python
for version in client.beta.agents.versions.list(agent.id):
    print(f"Version {version.version}: {version.updated_at.isoformat()}")
```

The results are paginated, and the SDK can fetch every page for you.